Some history rewrites can't be engineered away. Keep-tail compaction without the `compact-2026-09-04` beta is one example on Claude API models with preserved thinking, like Claude Haiku 5.5, where editing an earlier turn invalidates the thinking blocks after it. The remaining work is to quantify the loss, decide whether production should fail (`"error"`) or keep serving with less reasoning (`"drop_block"`), and write that value into `prefix_mismatch_behavior`. Documenting both the choice and its price saves the next engineer from arguing it again. The migration report files such a cause as *measured and decided*.